**Once Claude has made me a deck or a doc, am I stuck asking it for every little change? And where do these things end up afterward?**

You have two ways to revise. Claude will change any artifact (a work product made in the conversation and opened beside the chat) when you ask, and for a design, deck, doc, sheet, board or dashboard you can also make the edits directly yourself. Artifacts can be shared with your team. To get back to one later, open the Artifacts tab in Claude's sidebar. One condition applies on an Enterprise plan: an organization Owner decides which kinds of artifact are switched on, so what you can use there depends on that choice.